Imagine a conversation on the Claude API in which each turn involves several steps of reasoning, yet Claude keeps thinking less than the work deserves even after effort has been set. Repeating a reminder in each user message isn't necessary. The text "This task involves multistep reasoning. Think carefully before responding." requests more thinking, and putting it in the system prompt makes it steer adaptive thinking on all turns of the conversation.